`redacted_thinking` blocks, server tool results such as `web_search_tool_result`, and `fallback` blocks arrive whole in a Claude Messages API stream, with no `content_block_delta` events (the events that normally update a block in pieces). For `redacted_thinking`, this holds unless the request asks for token estimates. The `fallback` block appears at each model boundary of a server-side fallback.